**Effort: adjust it before switching Claude models**

Effort is a level set per request on Claude Platform, and it trades cost against intelligence without a change of model. When costs are too high and quality is fine, try lower effort on the model already in use. When quality is not good enough after effort was lowered, restore it. If effort was never lowered and results still fall short, move to the next model tier up and run it at its default effort.